**Three ways to get security center results in Claude Enterprise**

The security center, in beta for Claude Enterprise, checks how an organization has configured Claude. It covers the security settings for chat, Cowork, and Claude Code, and it measures them against Anthropic's configuration best practices. Its results can be reached as a page, as a report, or through an API.

| Route | What it is | Who can use it |
|---|---|---|
| Page | A single page in Organization settings that shows the settings and the comparison | Owners and the Primary Owner |
| Report | A download of the page, intended for auditors | Owners and the Primary Owner download it |
| API | The same results, read through the Compliance API | Organizations that have the Compliance API |

The first two routes depend on a person's role. The report is the page in downloadable form, so it comes from the Owners or the Primary Owner, who can then hand it to auditors.

The third route depends on what the organization has. API access to the results is available to organizations with the Compliance API, and what they read there matches what the page shows.

One caution holds for all three routes. Anthropic describes the security center as guidance, and says that it is neither a certification nor a guarantee of compliance with any law or standard. A downloaded report for auditors carries that same guidance and does not certify the organization.